# Forum thread: "My 500 error wasn't retried, and my other call waits too long"

**tomasz_k:** I'm calling the Claude API with the Anthropic PHP SDK. One request came back with a 5xx status and was never retried. Another got a 429 and paused longer than I expected before the next attempt. Is this a bug?

**ada.l:** Look at the response headers. When a response includes `x-should-retry`, the SDK obeys that header rather than the status code. The value is `true` or `false`, so a 5xx response marked `false` is not retried. The pause has a similar explanation: the SDK waits for as long as `retry-after` says. Its short exponential backoff is what it uses otherwise.

**tomasz_k:** That makes sense. My job queue already reschedules failed work, so can I stop the SDK from retrying at all?

**ada.l:** Set `maxRetries` to 0 when you build the client, and every request follows it:

```php
use Anthropic\RequestOptions;

$client = new Client(requestOptions: RequestOptions::with(maxRetries: 0));
```

**tomasz_k:** One import script runs outside the queue, though. That call should try harder.

**ada.l:** Give that call its own count with the `requestOptions:` named argument:

```php
use Anthropic\Messages\Model;
use Anthropic\RequestOptions;

$result = $client->messages->create(
    maxTokens: 1024,
    messages: [['role' => 'user', 'content' => 'Hello, Claude']],
    model: Model::CLAUDE_OPUS_5_6,
    requestOptions: RequestOptions::with(maxRetries: 5),
);
```

The client-level value is the default for all requests, and the per-request value configures just that one call.

**tomasz_k:** Done: zero retries inside the queue and five for the import.